Four outcomes get their own branch when a Go program's call to the Claude API fails: a bad model ID or resource, a rate limit, some other API error, and a failure at the transport level. The first three arrive as `*anthropic.Error` and differ by status code, while the fourth does not match that type. In the Go SDK, `errors.As` plus a `switch` covers them all:

```go
_, err := client.Messages.New(ctx, params)
if err != nil {
    var apierr *anthropic.Error
    if errors.As(err, &apierr) {
        switch apierr.StatusCode {
        case 404: // bad model ID / resource
        case 429: // back off and retry
        default: // other API error
        }
    } else {
        // transport-level error
    }
}
```